The weather routine in Anthropic's oncall-kit is a scheduled status report that a channel may run. It posts to the channel only when something on a fixed event list happens: no event, no post. Silence therefore means "nothing you care about changed", not "the routine is down". The full report still updates every cycle at the link pinned in the channel. A post that should have fired but did not is a gate-list bug, and once it is raised the gate list gets amended by pull request like any other playbook.